To describe a tool of their own to the Claude beta Messages API, developers must supply two things. One is the `name` that appears in `tool_use` blocks: letters, digits, underscores and hyphens, 1 to 128 characters long (`^[a-zA-Z0-9_-]{1,128}$`). The other is `input_schema`, a JSON schema of `type: "object"` that defines the shape of the input, where `properties` and `required` can be omitted. Extras such as `type: "custom"`, `input_examples` and `cache_control` are optional. This object is the custom tool definition, `BetaTool`.

```json
{
  "name": "list_orders",
  "input_schema": {"type": "object"}
}
```